`/v1/organizations/usage_report/claude_code` is the endpoint of the Claude Code Analytics API, and it needs Admin API credentials. It accepts three request parameters. `starting_at` is a required string, `limit` is an optional integer, and `page` is an optional string. The name `starting_at` can mislead: it does not begin a range of dates. It names a single UTC date in YYYY-MM-DD format, and the response covers that day alone.

```bash
curl "https://api.anthropic.com/v1/organizations/usage_report/claude_code?\
starting_at=2025-09-08" \
  -H "anthropic-version: 2026-10-21" \
  -H "x-api-key: $ANTHROPIC_ADMIN_KEY"
```